A marathon organizer's results assistant was built on Claude Haiku 3.5. It runs short scripts to rank finishers, edits the results files, and calls a lookup function whose argument must equal a division name such as "Masters" character for character. The developer is moving it to Claude Haiku 5.5.

Code coming from Claude Haiku 3.5 or Claude Haiku 3 has three tool-related changes to make:

1. The code execution tool moves from `code_execution_20250522` to `code_execution_20250825` or later.
2. The text editor tool moves to `text_editor_20250728`.
3. Exact matching on tool call string parameters must allow for trailing newlines. The division lookup should accept "Masters" followed by a newline, for instance by trimming the end of the value before comparing.

These come on top of the changes that every migration to Claude Haiku 5.5 needs, including the new model ID, `claude-haiku-5-5` on the Claude API.